**I asked Claude to test my iOS app from a project using Remote Control, and I expected the simulator to show up right in the project chat. Where is it?**

The test runs somewhere else. From a project, Claude tests your app in a separate session called a thread. When the thread appears in the project's conversation, click it. If the simulator still isn't visible, open the **⋯** menu in the thread's header and select **iOS Simulator**. That shows the iOS Simulator pane, Claude Code Desktop's live view of the simulated device, which is in public beta on macOS. Testing from Projects needs Claude Desktop v19.28495.0 or later, plus Remote Control turned on for the organization on Team and Enterprise plans.